Lucía maintains developer tooling at a fintech startup. One shared tool server listens on port 8443, another moves between ports, and engineers also test servers on their own machines. She needs approvals in Claude Code that fit each case.

A `serverUrl` entry in `allowedMcpServers`, which matches remote MCP servers by URL, can name a port or put `*` in its place. These are the alternatives she picks from:

```json
[
  { "serverUrl": "https://mcp.example.com:8443/*" },
  { "serverUrl": "https://mcp.example.com:*/*" },
  { "serverUrl": "http://localhost:*/*" },
  { "serverUrl": "*://mcp.example.com/*" }
]
```

The first allows port 8443 and nothing else. The second allows every port on that domain, 443 among them. The third covers any port on localhost. The fourth wildcards the scheme rather than the port: any scheme to `mcp.example.com` is allowed, but each one only on its own default port.